# Recipe: tally plugins by owner, creator, reach, and contents

**Goal:** a monthly summary of the plugins in a Claude Enterprise organization.

**You need:** an Enterprise Admin API key with `read:plugins`, and every page of `GET /v1/organizations/plugins` parsed into a Python list of dictionaries.

```python
from collections import Counter

def tally(plugins: list[dict]) -> Counter:
    counts = Counter()
    for p in plugins:
        counts["owner", p["owner"]["type"]] += 1
        creator = p["created_by"]
        counts["creator", creator["type"] if creator else "unrecorded"] += 1
        counts["reach", p["reach"]] += 1
        counts["marketplace", p["marketplace_id"]] += 1
        for c in p["components"] or []:
            counts["component", c["type"]] += 1
    return counts
```

**Owner.** The type is `organization`, or `user` (with a `user_id`) for a member's personal marketplace. If you add a tally of `organization_installation_preference`, the organization-wide setting, limit it to organization-owned plugins. Member-owned ones read `null` there and in `organization_installation_preference_inherited`, the flag that says whether the value comes from the marketplace's default.

**Creator.** A `user_actor` is a person in claude.ai, with a `user_id` and an `email_address` that might be `null`. An `api_actor` is an API key, with an `api_key_id` prefixed `apikey_`. The code counts whatever type arrives because others might appear. The "unrecorded" bucket catches `null`, which plugins synchronized from Git typically show.

**Reach and marketplace.** Expect `contained`, `privileged`, `remote`, or `null`, each describing the served version. The `marketplace_`-prefixed ID names the marketplace that holds the plugin.

**Components.** Entries arrive sorted by type as `skill`, `mcp_server`, `command`, `agent`, `hook`, `cli`, and then by name. The `or []` guards against an unrecorded list, which is `null`. When printing entries, remember that MCP servers (named by manifest key), hooks (by event), and CLIs (by executable) never have a description.